Dmitri schedules deliveries for a furniture workshop and asks Claude to adjust a route-planning skill he installed earlier. He wants to know where the edits will be made, since the installed folder might not accept changes.

The skill-creator skill from Anthropic's anthropics/claude-plugins-official repository warns that the installed skill path may be read-only. When updating an existing skill, Claude is told to copy it to a writeable location first, namely `/tmp/skill-name/`, edit it there and package from the copy:

```bash
python -m scripts.package_skill <path/to/skill-folder>
```

Here the path points at the copy. If Claude packages manually instead, it stages the files in `/tmp/` first and then copies them to the output directory, because direct writes may fail due to permissions. This guidance is given for Claude.ai, and the Cowork instructions point to it too.